The preceding-turn rule for mid-conversation system messages in the Claude Messages API (select models) allows exactly two predecessors. It governs `role: "system"` entries that carry content, meaning `text`, `tool_addition` or `tool_removal` blocks. The first permitted predecessor is a `user` turn, and a turn made of `tool_result` blocks qualifies. The second is an `assistant` turn ending in a server tool result, although only `text` blocks are accepted after it. With any other turn directly before the system message, the API returns a 400 error.